**Do I need a specific ticker in mind before using Claude's Equity Research plugin?**

Not for every use. The Idea Generation example in the Claude marketplace listing for the Equity Research plugin names a sector and no individual company:

"Screen for high-conviction investment ideas in the enterprise software sector"

Here the request is a screen, the target is high-conviction investment ideas, and the scope is enterprise software. This differs from two other examples in the Equity Research listing that do start from a single company: the Earnings Analysis prompt names AAPL, and the Initiating Coverage prompt names Shopify.